# Tokens plus a second meter: how Claude Platform features are billed

Input and output tokens are the common meter across Claude Platform. A useful way to sort features is to ask whether a second meter runs beside the tokens and, if so, what it measures.

**No second meter.** The text editor tool has the same pricing structure as other tools used with Claude, and its usage is charged at the standard input and output token prices of the model in use. The web fetch tool also adds no charge beyond tokens, even though the Claude API counts its calls.

**A meter that counts uses.** Web search is charged in addition to tokens. A response reports server tool calls under `usage.server_tool_use`:

```json
{
  "usage": {
    "server_tool_use": {
      "web_search_requests": 1
    }
  }
}
```

One web fetch appears in the same place as `"web_fetch_requests": 1`. Having a counter does not imply having a fee: of these two tools, only web search is billed per request.

**A meter that measures time.** Claude Managed Agents is billed on two dimensions, tokens and session runtime.

For Managed Agents, the platform determines how those charges are expressed and who sets them. On Claude Platform on AWS, a session's token and runtime charges both convert, at the standard rate, to a billing unit called Claude Consumption Units. Claude Models on Google Cloud (Anthropic managed) bills usage in Claude Consumption Units as well. Amazon Bedrock is different: AWS bills Managed Agents usage there, and Anthropic's listed Managed Agents rates don't apply. For self-hosted Claude Managed Agents, your Anthropic account team supplies the pricing.